**The open gaps tracker in the Regulatory Counsel plugin**

Anthropic's claude-for-legal repository on GitHub includes a Regulatory Counsel plugin, kept under the name regulatory-legal. The plugin watches regulatory feeds, compares new regulations against an organization's policy library, and surfaces the gaps it finds. One of its skills, a file of instructions that Claude follows when it is invoked, keeps track of those gaps. The skill is named `gaps` and is invoked as `/gaps`. Its description calls it an "Open gaps tracker — what's flagged and not yet closed."

The description also lists when the skill should be used. It applies when a user asks "what gaps are open", "gap tracker" or "remediation status", and when a user wants to close a tracked gap or risk-accept one. The skill takes one optional argument, described by this hint:

```
argument-hint: "[optional: --close GAP-ID | --accept GAP-ID]"
```

`GAP-ID` stands for the identifier of the tracked gap, and the vertical bar separates the two alternatives.

Whatever the argument, the first instruction to Claude is the same: read the gap tracker, a YAML file stored at this path:

```
~/.claude/plugins/config/claude-for-legal/regulatory-legal/gap-tracker.yaml
```

When neither `--close` nor `--accept` is given, the skill directs Claude to report the open gaps by age and by materiality. Materiality has a local meaning in this plugin, because its cold-start interview on first run learns what "material" means to the user. The plugin's README names gap triage among the primary workflows of compliance and regulatory counsel, and it states that every output is a draft for attorney review rather than a legal conclusion.